Bug tickets pile up for a fleet-maintenance assistant that falls back from Claude Fable 5.1 to Claude Haiku 5.5: each fallback produces findings about lost reasoning. The lead needs to know which tickets are real defects.

Under preserved thinking on the Claude API, a model switch yields findings of two shapes, and only the second is a harness bug.

First, the conversation reaches a model that cannot read its `thinking` blocks. This shows as `model_binding_mismatch` on the Claude Haiku 5.5 turns. It is a routing decision: accept those turns without the reasoning, or switch models only at conversation boundaries.

Second, the switch triggers an edit, such as stripping thinking blocks or leaving a fallback banner in `system`. That is an ordinary prefix break, seen for example as `system_rerendered` on the first Claude Fable 5.1 turn afterwards. Stripping is unnecessary, since the API already leaves out unreadable blocks.